Rosa runs a small catering business and has already linked her Google Calendar to Claude. One morning she asks Claude to find the message in which a client changed the guest count for a wedding lunch. The lunch is on her calendar, but the message she wants sits in her inbox.

The feature that fits is the Gmail connector. A connector links Claude to an outside service, and Gmail and Google Calendar each have their own. The Google Calendar connector covers meetings, attendees and availability, and it lets Claude add, change or delete events and respond to invitations. Searching and analyzing emails is the job of the Gmail connector.

Rosa therefore needs Gmail as a second connector. She finds it in the Connectors directory, connects it, and then asks Claude to search her emails for the client's revised headcount.